# Planning memo: replacing deprecated Claude models on Amazon Bedrock

**Scope.** Our `bedrock-runtime` services call three deprecated models. Each call uses an inference profile ID (routing prefix, period, base model ID), and we want replacements that keep the prefix in use.

**Dates.** AWS operates Bedrock and sets its lifecycle dates, which can differ from the Claude API schedule. We take each retirement date from Amazon Bedrock's model lifecycle page.

**What we run now**

| Deprecated model | Base ID | Prefixes |
| :-- | :-- | :-- |
| Claude Opus 4.1 | `anthropic.claude-opus-4-1-20250805-v1:0` | `us` |
| Claude Opus 4.5 | `anthropic.claude-opus-4-5-20251101-v1:0` | `global`, `us`, `eu` |
| Claude Sonnet 4.5 | `anthropic.claude-sonnet-4-5-20250929-v1:0` | `global`, `us`, `eu`, `jp`, `au` |

**Candidates that keep any prefix.** Seven models besides Sonnet 4.5 take all five: Claude Opus 5.5 (`anthropic.claude-opus-5-5`), Opus 4.8 (`anthropic.claude-opus-4-8`), Opus 4.7 (`anthropic.claude-opus-4-7`), Sonnet 5.5 (`anthropic.claude-sonnet-5-5`), Sonnet 4.6 (`anthropic.claude-sonnet-4-6`), Haiku 5.5 (`anthropic.claude-haiku-5-5`) and Haiku 4.5 (`anthropic.claude-haiku-4-5-20251001-v1:0`).

**Candidates missing `jp`.** Claude Opus 5 (`anthropic.claude-opus-5`), Opus 4.6 (`anthropic.claude-opus-4-6-v1`) and Sonnet 5 (`anthropic.claude-sonnet-5`) cover `global`, `us`, `eu` and `au`. They can take over the Opus 4.1 and Opus 4.5 prefixes, but they can't replace a `jp` call to Sonnet 4.5.

**Candidates matching Opus 4.5 exactly.** Claude Fable 5.2 (`anthropic.claude-fable-5-2`) and the limited-availability Claude Mythos 5.2 (`anthropic.claude-mythos-5-2`) take `global`, `us` and `eu`, without `jp` or `au`.

**SDK caution.** Models numbered 4.6 or lower don't support API version `2026-10-21` on Bedrock, which the latest Anthropic SDK sends by default, and such requests can return a 400 error. Services that call those models through the SDK keep their current SDK version pinned.